**`default_config` and `configs` as an allowlist**

`default_config` and `configs` are two keys of the `agent_toolset_20260401` toolset in Claude Managed Agents (beta). Used together, they form an allowlist. `default_config` with `"enabled": False` turns the tools off as a baseline and also carries the `permission_policy`. Each `configs` entry of the form `{"name": ..., "enabled": True}` then turns one tool on. The agent ends up with just the tools named in `configs`. In Python, the list below is passed as `tools` to `client.beta.agents.create`.

```python
tools = [{
    "type": "agent_toolset_20260401",
    "default_config": {"enabled": False, "permission_policy": {"type": "auto"}},
    "configs": [{"name": n, "enabled": True} for n in ("read", "glob", "grep", "web_fetch", "web_search")],
}]
```